**Questions teams ask before adopting async compaction on the Claude API**

*Is async compaction a separate API?*
No. Async compaction is another name for background compaction, which builds on on-demand compaction: your application asks Claude to summarize the conversation and gets back a compaction block that stands in for the summarized messages. Two things change relative to the regular compaction loop. The summary request runs while the conversation carries on with its full history, and the replacement of old messages waits until the block comes back. The request, the block, the way you continue from the summary and the way you handle a missing summary or an error are all unchanged.

*Is it generally available?*
It is in beta and uses the beta header `compact-2026-09-04`. The beta covers the Claude API, Amazon Bedrock, Claude Platform on AWS, Claude Models on Google Cloud (Google managed) and Microsoft Foundry. On Amazon Bedrock `bedrock-runtime`, you reach it through the InvokeModel API and put the beta in the request body.

*Which models can use it?*
These eighteen are supported on the Claude API, and other platforms may offer fewer of them:

- Fable: `claude-fable-5-2`, `claude-fable-5-1`, `claude-fable-5`
- Mythos: `claude-mythos-5-2`, `claude-mythos-5-1`, `claude-mythos-5`, `claude-mythos-preview`
- Opus: `claude-opus-5-6`, `claude-opus-5-5`, `claude-opus-5`, `claude-opus-4-8`, `claude-opus-4-7`, `claude-opus-4-6`
- Sonnet: `claude-sonnet-5-6`, `claude-sonnet-5-5`, `claude-sonnet-5`, `claude-sonnet-4-6`
- Haiku: `claude-haiku-5-5`

*Does the summary request get special treatment under rate limits?*
It does not. The compaction request is counted against your rate limits the same way as every other request. For as long as it runs, your application holds two requests open: the summary request and the conversation's current turn.